Claude Cowork builds and runs the operational layer of product management in the Launch stage advice of Anthropic's Founder's Playbook. The playbook assigns it this role once process design, done with Claude, is finished. The work consists of scheduling sprint ceremonies, routing incoming bug reports to the right place, compiling weekly metrics from the startup's connected data sources, and maintaining the feedback loop that keeps user signals flowing into product decisions.